`opusplan[1m]` is the form of Claude Code's `opusplan` alias that requests the 1M context window. `opusplan` itself plans with `opus` and executes with `sonnet`, and the `[1m]` suffix is for cases where those two aliases don't have the 1M window by default. Set it as the model, for example:

```
/model opusplan[1m]
```

The larger window does not extend Opus planning: past 200K tokens, plan mode still uses Sonnet.